**`${CLAUDE_PLUGIN_ROOT}`**

`${CLAUDE_PLUGIN_ROOT}` is the variable that holds a Claude Code plugin's install directory, and the plugin uses it to point at the files it ships with. Each version of the plugin has its own cache directory, so the path changes when the plugin updates. For that reason a plugin shouldn't write state there. Data that must outlast an update belongs in `${CLAUDE_PLUGIN_DATA}`.

```json
"args": ["${CLAUDE_PLUGIN_ROOT}/server.js"]
```